**Q: My schemas mark optional fields with `nullable`. Claude Opus 5.6 rejects them. Also, what happens if the model just can't produce output that fits a schema?**

`nullable` is not a JSON Schema keyword, and that's the cause. Claude Opus 5.6 and Claude Sonnet 5.6 return a 400 when a structured-output schema or a strict-tool schema contains any keyword outside JSON Schema. Strip such keywords out and express the schema using JSON Schema only.

Your second case looks different depending on platform. When output from these two models never matches its schema, the response is an HTTP 200 with `stop_reason: "schema_enforcement_failed"`, so a successful status code doesn't prove the output is valid and you should read `stop_reason`. On Amazon Bedrock, that same failure arrives as a 400.